# Worked Example: A Research Session on Claude Code 0.2.108

A developer running Claude Code 0.2.108 (May 13, 2025) wanted to plan a library upgrade. The steps show which features were available at that version and which release had supplied each one.

1. **Asking for a plan.** She wrote, "think harder about how to upgrade this library, and make a plan." Version 0.2.44 (April 2, 2025) had made that wording meaningful: saying "think", "think harder" or "ultrathink" asked Claude to plan with thinking mode.
2. **Supplying a link.** She pasted the URL of the library's release notes. The web fetch tool from version 0.2.53 (April 2, 2025) let Claude view URLs pasted in by the user.
3. **Going beyond the link.** For pages she had not supplied, Claude could search the web, an ability added in 0.2.105 (May 8, 2025). Since 0.2.70 (April 17, 2025), it could also run multiple web queries in parallel and use network commands like curl.
4. **Correcting course.** Partway through, she typed that only the latest major version mattered. Version 0.2.108 let such a message steer Claude in real time. Version 0.2.75 (April 21, 2025) had earlier offered queuing: pressing Enter lined up additional messages while Claude was working.
5. **Returning the next day.** She picked up where she had left off:

```bash
claude --continue
```

Both `claude --continue` and `claude --resume` dated from 0.2.93 (April 30, 2025), which also gave Claude a Todo list to help it stay on track and be more organized. Step 5 had one condition: 0.2.100 (May 2, 2025) made db storage optional, and missing db support disabled both flags.